Suppose Claude should have `read_console` available but not `navigate`, and your driver class `MyBrowser` for the beta browser toolset already implements `read_console`. Set the first to enabled and the second to disabled when constructing the driver, using `configs`. With the Anthropic TypeScript SDK:

```typescript
new MyBrowser(backend, {
  configs: { read_console: { enabled: true }, navigate: { enabled: false } }
});
```

Python code expresses the identical settings as a dictionary:

```python
MyBrowser(
    backend, configs={"read_console": {"enabled": True}, "navigate": {"enabled": False}}
)
```